**Keeping a live activity feed populated**

Consider an agent UI that prints a short line from the model before each tool runs. On Claude Opus 5 and Claude Opus 4.8 those lines arrive as `text` blocks. After a move to Claude Fable 5.2, the feed has to draw from non-empty `thinking` blocks between `tool_use` blocks. The request must also ask for their content. To get progress updates as text with reasoning hidden, use the beta value `"updates"`. To get updates and summarized reasoning together, use `"summarized"`. Both are values of `thinking.display`.